Every few weeks, Rashid improves the grading helper that his tutoring company's main agent calls. He left the version out of the reference, expecting it to mean "always the newest", yet the reference has not moved.

With the `anthropic_beta_agent` resource of the Anthropic Terraform provider, which defines a Claude Managed Agents agent, an omitted `version` stays at the version that was latest when the agent was added. To follow new versions, an `agent` entry in `multiagent.multiagent_20261001.subagents.enabled.predefined_agents` must set `version` to the referenced agent's own `version`, which is a read-only attribute of the resource:

```terraform
predefined_agents = [{
  agent = {
    id      = anthropic_beta_agent.grader.id
    version = anthropic_beta_agent.grader.version
  }
}]
```

Here `grader` is Rashid's name for the helper resource. With this reference, the entry follows new versions of the agent that gets spawned as a session thread.